**New admin here. I need to raise the context window for an unrecognized model ID on our LLM gateway. Can I just create a fresh Claude Code managed settings file with `CLAUDE_CODE_MAX_CONTEXT_TOKENS` in it? It seems harmless, since it's only one variable.**

It carries a risk. New Claude Code managed settings can replace Claude Desktop's policy, and that includes the sandbox, so adding one variable can affect more than the context window. Follow the documented procedure "Add a key to Claude Code managed settings" when you make the change. The variable itself belongs in the `env` block on each device, with the window in tokens as its value, such as `500000`. It changes the window only where a Claude Desktop session would assume 200K tokens for a model ID that it doesn't recognize.